**AI Reg Gap Checker and AI Policy Monitor**

The AI Reg Gap Checker is an agent in the `ai-governance-legal` plugin of Anthropic's Claude for Legal repository. It diffs a new AI regulation against the user's current governance posture. The AI Policy Monitor, also in that plugin, sweeps saved AIAs (AI impact assessments), triage results and vendor reviews for AI-policy drift. They are run, respectively, with:

```
/ai-governance-legal:reg-gap-analysis
/ai-governance-legal:policy-monitor
```